An operations analyst at a university is scripting the setup for a new term. Each department should have its own home for videos in Zoom, so his script has to see which ones exist and then make the missing ones.

In the Zoom Video Management API these are channels, and both tasks use one path. The endpoint inventory in the Zoom plugin, a partner-built Claude plugin in Anthropic's knowledge-work-plugins repository, lists them as follows:

```
GET  /video_management/channels   # List channels (listVideoChannels)
POST /video_management/channels   # Create a channel (createChannel)
```

The HTTP method decides what happens: GET lists channels and POST creates one. The names `listVideoChannels` and `createChannel` are the operation IDs. Both paths sit under the base URL `https://api.zoom.us/v2`, and the plugin advises checking each operation's exact scopes on Zoom API Hub before implementation.